# Worked Example: When Will a Claude Enterprise Chat Be Deleted?

An organization on the Claude Enterprise plan has set a custom data retention period of 30 days for chats, the shortest period allowed. A team member wants to know when a particular conversation will be removed. The conversation includes an artifact, a piece of content that Claude produced within the chat.

**Find the starting point.** Retention is measured from the last observed activity, and for a chat that is the time of its last message. Here the last message was sent at 3PM UTC on March 1.

**Add the period.** Thirty days after March 1 is March 31.

**Apply the deletion time.** Deletion happens at midnight UTC on the scheduled day, not at the hour of the last message. The conversation is deleted at midnight UTC on March 31.

**Identify what is removed.** A chat that reaches the end of its retention period is deleted along with any artifacts inside it, so the artifact disappears at the same time. Chat deletion also covers chats within projects, although a custom period set for projects supersedes the one set for chats.

**First variation.** Suppose the team member sends another message on March 10. That message becomes the last one in the conversation, so the 30 days are counted from March 10 instead of March 1.

**Second variation.** Suppose the organization uses a three-month period. Each month is counted as 30 days, so the chat is kept for 90 days from its last message, whatever the lengths of the calendar months involved.